# Review checklist for a drafted Protocol Summary

A reviewer can use these questions to compare a draft with the instructions in "Clinical Protocol Foundation", the Step 2 subskill of the clinical-trial-protocol skill in Anthropic's anthropics/healthcare repository. The skill's README states that generated protocols do not substitute for professional biostatistician review, FDA Pre-Submission meetings or legal review.

**Structure**
- Does protocol Section 1, PROTOCOL SUMMARY, come close to its 150-line target?
- Are its three components present? They are 1.1 Synopsis at 50 lines, 1.2 Schema at 30 lines and 1.3 Schedule of Activities (SoA) at 50 lines.

**Title rows of the Synopsis**
- Does the full title state the study type, in wording like "A Randomized, Double-Blind, Placebo-Controlled"?
- Does it name the intervention, the indication and the population?
- For a drug, does it say "Phase 2" or "Phase 3"? A device title may leave the phase out or use "Pivotal".
- Is the Short Title 50 characters or less?
- Does the version read "Version 1.0 Draft" with the current date?

**Objectives and endpoints**
- Is there exactly 1 primary objective, with 2-4 secondary objectives and, if applicable, 1-3 exploratory ones?
- Is there exactly 1 primary endpoint with measurement timing, with 2-5 secondary endpoints that also carry timing and any applicable exploratory endpoints?
- Do both lists match Section 4 exactly, as the skill requires?

**SoA notation**
- Is each performed procedure marked X?
- Are continuous items, such as concomitant medications and adverse event (AE) assessment, marked X---X?
- Do footnotes use the forms ^a^, ^b^ and ^c^?